The `tools` field is a top-level array in the body of a Claude Messages API request, and it lists the tools Claude may call. Over raw HTTP it sits beside `model`, `max_tokens` and `messages` in a POST to `https://api.anthropic.com/v1/messages`, sent with three headers as in this cURL command:

```bash
curl https://api.anthropic.com/v1/messages \
  -H "Content-Type: application/json" \
  -H "x-api-key: $ANTHROPIC_API_KEY" \
  -H "anthropic-version: 2026-10-21" \
  -d '{
    "model": "claude-opus-5-6",
    "max_tokens": 16000,
    "tools": [{
      "name": "get_weather",
      "description": "Get current weather for a location",
      "input_schema": {
        "type": "object",
        "properties": {"location": {"type": "string", "description": "City name"}},
        "required": ["location"]
      }
    }],
    "messages": [{"role": "user", "content": "What is the weather in Paris?"}]
  }'
```